Halfway through migrating a client's product catalogue, a web developer has to stop for the day. Tomorrow the agent helping him will start in a new session, and he does not want to rebuild from scratch where the work stood.

The Dazzer plugin in the Claude plugin marketplace includes a skill called keeping-your-place for exactly this gap. It describes how an agent's working place survives a reset, a compaction or a fresh session. The skill's description says that keeping that place is part of what the person installed Dazzer for, and it covers resuming when work carries on from earlier. Dazzer itself is a memory that a person and their team's AI tools read from and save to, reached by signing in with a Dazzer account, and keeping-your-place is one of the seven skills that hold its rules.